A media company runs its subtitle-translation pipeline on Amazon Bedrock and its newsroom research tool on Claude Models on Google Cloud (Google managed). A developer is told to arrange zero retention on Claude's most capable models for both and drafts a single request to one contact.

Two requests are needed, because access to Enterprise Frontier Safeguards (EFS) follows a different route on each platform. EFS is the beta Zero Data Retention offering for eligible organizations.

For the research tool on Claude Models on Google Cloud (Google managed), access comes through the company's Anthropic account team. For the subtitle pipeline on Amazon Bedrock, access comes through AWS. One condition is worth checking before sending either message: with a Business Associate Agreement (BAA) with Anthropic, EFS is not currently available on Claude Models on Google Cloud (Google managed) or Amazon Bedrock.